An administrator building an MDM profile for a Claude Desktop fleet that uses a bootstrap server can leave out the setting for the inference provider. In this deployment, the app fetches a per-user JSON configuration from the organization's HTTPS endpoint at `bootstrapUrl`, and that response becomes the effective configuration. The provider value arrives as part of it, so the profile needs no `inferenceProvider` key.